**Q: My Claude Opus 5 coding agent handed a single-file edit to a subagent. Would banning delegation outright be the fix?**

A ban gives up the cases where subagents fit. Claude Opus 5 delegates more readily than prior models, and the recommended response to excessive use is to state when delegation is and isn't warranted. Anthropic's general sample prompt for subagent usage draws the line like this:

```text
Use subagents when tasks can run in parallel, require isolated context, or involve
independent workstreams that don't need to share state. For simple tasks, sequential
operations, single-file edits, or tasks where you need to maintain context across steps,
work directly rather than delegating.
```

Your single-file edit falls on the work-directly side, along with simple tasks, step-by-step operations and anything where context must carry forward. Parallel work, isolated-context work and independent workstreams that share no state remain open to subagents.